**`http://` or `https://` for MCP tunnel routes?**

Claude Enterprise. The tunnel is already TLS, so does the scheme matter?

**Answer:** It matters for the last hop. The tunnel's TLS session ends at your proxy, which decrypts each request and then forwards it along a route to the MCP server. With an `http://` route, traffic between the proxy and the server is unencrypted. If your network needs encryption past the proxy, choose `https://` routes. Changing the scheme isn't the whole job: `https://` routes need a certificate authority (CA) setting in the proxy settings, so configure that too.